Test notes at a construction bidding tool live in scattered chat messages: "try the PDF again, see if it looks right." The developer wants a repeatable record of each check on how Claude pulls text from tender documents.

Anthropic's example evaluation for an Agent Skill (instructions Claude loads when relevant) is a data-driven JSON object with a simple testing rubric:

```json
{
  "skills": ["pdf-processing"],
  "query": "Extract all text from this PDF file and save it to output.txt",
  "files": ["test-files/document.pdf"],
  "expected_behavior": [
    "Extracts text content from all pages in the document without missing any pages",
    "Saves the extracted text to a file named output.txt in a clear, readable format"
  ]
}
```

`skills` lists the Skills under test, `query` holds the task, `files` names the input files, and `expected_behavior` is an array of statements that describe success. There is currently no built-in way to run these evaluations, so the developer has to create the system that executes them.